A script for a recipe app links its Claude workspace to the company's own Google Cloud Storage bucket. It sends only the storage setting, and the request fails with `error.details.error_code` set to `human_review_on_with_external_storage`.

In Enterprise Frontier Safeguards (EFS, beta), an Admin API attach of a customer-owned bucket doesn't turn Anthropic Human Review off by itself. The fix is to set `inference_data_privacy.human_review` to type `disabled` in the same request, shown here in Python:

```python
client = anthropic.Anthropic()

client.beta.organization.workspaces.update(
    "wrkspc_01AbCdEfGhJkLmNpQrStUvWx",
    inference_data_privacy={
        "safeguards_storage": {
            "type": "external",
            "external_storage_id": "estrg_01SDCCSbTxrXDpWc1phhtcfK",
        },
        "human_review": {"type": "disabled"},
    },
    betas=["efs-2026-10-01"],
)
```

A different code, `approval_required`, can't be solved by editing the request. It means the organization has to get Anthropic's approval to turn Anthropic Human Review off.